The offboarding checklist at a drone-photography company has one line for cloud tools: revoke the departing person's Google Cloud access. An intern who built an hourly weather-briefing agent leaves on Friday, and the team lead assumes that line will end the briefings too.

It won't. The briefing job is a scheduled deployment in Claude Managed Agents (beta, header `managed-agents-2026-04-01`), which starts agent sessions on a cron schedule. On Claude Models on Google Cloud (Anthropic managed), a deployment keeps running after its creator's Google Cloud access is revoked. Stopping it takes a pause or an archive. With the Python SDK:

```python
client.beta.deployments.pause(deployment.id)    # can be unpaused later
# or
client.beta.deployments.archive(deployment.id)  # terminal
```

Pause suits a job that a colleague may take over. Archive ends the schedule and leaves the deployment unmodifiable.